# How to register an organization webhook endpoint with curl

These steps create an organization webhook endpoint through the Claude API: an HTTPS URL, owned by your organization, that Anthropic delivers events to. The feature is in beta and is not available to organizations with HIPAA readiness enabled.

**1. Prepare the body.** Two parameters are required. `url` is the HTTPS address that deliveries go to, with a minimum length of 1. `enabled_events` lists the event types to deliver and must contain at least one. You may add `name`, a short label, and `description`, notes about the endpoint.

**2. Send the request.** This call subscribes a URL to two `user_profile` events:

```bash
curl https://api.anthropic.com/v1/organizations/webhooks \
    -H 'Content-Type: application/json' \
    -H 'anthropic-version: 2026-10-21' \
    -H 'anthropic-beta: webhooks-2026-10-07' \
    -H "Authorization: Bearer $ANTHROPIC_API_KEY" \
    -d '{
          "enabled_events": [
            "user_profile.enforcement_action_opened",
            "user_profile.enforcement_action_resolved"
          ],
          "url": "https://example.com/anthropic-webhooks",
          "name": "Enforcement actions"
        }'
```

**3. Handle a `404` if you get one.** Leaving out `anthropic-beta: webhooks-2026-10-07` produces a `404`, exactly as if the API did not exist. The same status comes back while the feature is still off for your organization, since Anthropic turns it on for each organization.

**4. Save the signing secret right away.** A successful response contains `signing_secret`, a string that starts with `whsec_`. Anthropic signs its deliveries to this endpoint with that value. You cannot fetch it later, because no read returns it. If you need a new one, regenerate the signing secret.